**I'm new to security agents and keep seeing the name Outtake next to Claude. Their product is basically one chatbot that analysts ask questions, isn't it?**

That is not how Anthropic describes it. According to Anthropic's on-demand webinar "Long Running Agents: How Outtake built a cyber investigator on Claude," Outtake built a cyber investigator on Claude that takes the form of a fleet of long-running cyber agents. The webinar's description also gives the motive: AI is making it cheaper and faster for bad actors to operate online, and Outtake built its fleet of agents in response. Anthropic lists the webinar under the Claude Platform label.